**Reading the service account on a federation rule**

To see which service account a federation rule points at, look for an ID with the `svac_` prefix, such as `svac_01SDCCSbTxrXDpWc1phhtcfK`. It is stored in `service_account_id`, next to `service_account_name` and a `type` of `"service_account"`. These three fields form the rule's `target` object in the example response of List Federation Rules, the beta organization endpoint of the Claude API at `GET /v1/organizations/federation_rules`.